**Q: MCP tunnels, PHP. Where does the relay token come from?**

It comes back in the response when you create the tunnel. For the MCP (Model Context Protocol) tunnels beta, version 0.53.0 of the Anthropic PHP SDK (2026-09-30) began returning the relay `token` in the tunnel create response. It is a one-time token, so capture it from that create response.

That release also added a `transport` object to the Tunnel resource. The object is read-only: your code can inspect it on a Tunnel but cannot set it. Both changes shipped as part of the MCP tunnels beta, so you need 0.53.0 or later for SDK support of either one.